**When I type a question into the TypeScript MCP tutorial client, does Claude call the server directly, once per question?**

Neither part is right: the client makes the calls, and there can be several rounds. In the TypeScript client from the Model Context Protocol (MCP) "Build an MCP client" tutorial, your query is added to the conversation, which goes to Claude together with the tool descriptions. Claude decides which tools to use, if any. The client executes the requested tool calls through the MCP server and sends the results back to Claude.

That decide, execute and return cycle repeats while Claude keeps asking for tools, up to the limit in the client's `MAX_TOOL_TURNS` constant. After that, Claude's natural language response is displayed to you.